**`JsonElement` values in a beta tool call (Anthropic C# SDK)**

`JsonElement` is the value type of `BetaToolUseBlock.Input`, which is declared as `IReadOnlyDictionary<string, JsonElement>`. When a beta Claude API response contains a tool-use block, each argument of the call is stored under its name as the string key. Indexing returns the element, and an extractor such as `GetInt32()` or `GetString()` then yields a C# value.

```csharp
if (block.TryPickToolUse(out BetaToolUseBlock? tu))
{
    int a = tu.Input["a"].GetInt32();
    string s = tu.Input["name"].GetString()!;
}
```